Last month a backend developer installed several add-on packages to try them out, and now he wants to switch two off for a while and remove a third entirely. These packages are Claude Code plugins, which add things such as skills, agents, and hooks, and the Code tab of the Claude Desktop app can manage them. When the **+** menu next to the prompt box shows a **Plugins** entry, he selects **Plugins > Manage plugins**, where he can enable, disable, or uninstall them. There is a second route if he is working in a local session: clicking **Customize** or **Plugins** in the sidebar. He disables the two he may want again and uninstalls the one he no longer needs.